Kenji maintains the admin scripts for a game studio. He has an Admin API key ready and wonders whether it will let him manage the accounts used by the studio's automated services.

It will not. In the Claude API's beta Organization endpoints, no operation under `/v1/organizations/service_accounts` accepts Admin API keys. The restriction covers all eight service account calls: create, list, get, update and archive, plus adding, listing and removing a service account's workspaces. Even the read-only calls are included.

Each of them requires an OAuth access token with the `org:admin` scope. Kenji can obtain one by running:

```
ant auth login --scope org:admin
```

The other way to get the token is through a workload identity federation (WIF) rule. The guide "Manage WIF with the Admin API" has more on the subject.